**Q: I keep seeing two different things mentioned, an add-on and some connectors, and both involve Claude and Google files. What's the difference, really?**

They differ in where you start. With the Claude for Google Workspace add-on, you begin in Google Docs, Sheets, or Slides, and Claude opens in a sidebar beside the file you have open. The Google Docs, Sheets, and Slides connectors run in the opposite direction: you begin in Claude, and Claude creates and edits your Google files from the chat. Someone already working in a spreadsheet would use the add-on's sidebar, while someone talking to Claude who wants a new slide deck made would use a connector. Anthropic announced both on October 6, 2026, and both were in beta.